**Getting a skill's output onto disk**

Q: Hi all, I'm new to this and a bit lost. I'm using Claude's Agent Skills from a Java service, and I can't tell which classes set up the request or how I fetch whatever the skill produces afterward. Any pointers?

A: In the Claude API Java SDK, an Agent Skills request is built from three types: `ContainerParams`, `SkillParams` and the code execution tool class `CodeExecutionTool20260521`. The feature is non-beta, so you send the request with `client.messages()`. Once you have the id of the output file, download it through the files client:

```java
client.files().download(fileId);
```

Note the date suffix on the tool class: `CodeExecutionTool20260521` is the version that goes with Agent Skills.